`managed-agents/self-hosted-sandboxes/webhook-demo/agents/webhook-demo.md` is a file in the anthropics/claude-quickstarts GitHub repository. It defines the one demo agent shared by the webhook-started providers of the self-hosted sandboxes quickstart, which live in `cloudflare-containers/`, `cloudflare-worker/`, `daytona/`, `modal/` and `vercel/`. The file's frontmatter holds the agent's configuration, and the prose beneath it is the system prompt. All five providers run this agent against the same self-hosted environment, which is declared in `environments/webhook-demo.yaml`.